**Query rules in Anthropic's search nudge for Claude Fable 5.1**

Anthropic's search nudge, a system prompt addition for Claude Fable 5.1 at `low` effort, sets both the order of work and the content of the queries. The search comes first and the answer second. At least one query must contain the name in the exact form the user supplied. Reformulated queries are welcome, but they accompany the verbatim one. The relevant clause reads:

```text
search before answering, and include the name as the user wrote it in at least one query alongside any reformulations.
```